What is kept when a Claude API tool enforces its schema? Only the JSON schema, which is cached for as long as 24 hours after it was last used. The prompts sent and the outputs Claude returns are not stored. These terms, along with restrictions that apply to Covered Models, describe the qualified zero data retention (ZDR) eligibility of strict tool use, the feature turned on by `strict: true` in a tool definition.